**Finished, capped, or out of room?**

*Big `max_tokens` request to `claude-opus-5-6`, Python. How do I tell a complete answer from a clipped one, and get the length?*

Match on `stop_reason`, the Claude Messages API field that records why generation ended, and read `response.usage.output_tokens` for the count.

```python
response = client.beta.messages.create(
    model="claude-opus-5-6",
    messages=[{"role": "user", "content": prompt}],
    max_tokens=20000,
)
n = response.usage.output_tokens

match response.stop_reason:
    case "model_context_window_exceeded":
        print(f"{n} tokens (context limit reached)")
    case "max_tokens":
        print(f"{n} tokens (max_tokens reached)")
    case _:
        print(f"{n} tokens (natural completion)")
```

The first case means that the context window filled up. The second means that exactly the requested number of tokens was generated. Both are truncations. The default branch is treated as natural completion, but it catches every other value too, so give `refusal` its own case if you need to tell it apart.